**The `double_click` browser tool**

`double_click`, part of the browser toolset in the Claude platform's beta Messages API, performs a double left-click at a viewport coordinate or on an element by reference. Its input is `BetaBrowserDoubleClickInput`:

```
target: BetaBrowserClickTarget
modifiers: optional string or null
tab_id: optional string or null
```

`modifiers` is a key chord held for the duration of the action, e.g. "shift", "ctrl+shift" or "cmd+alt". When `tab_id` is omitted, the action goes to the active tab.